**Q: I do competitor research for our marketing team and would love to stay in the terminal. Does QuickDesign's command-line tool let me see what ads other brands are running?**

It does, through a feature called Spy Brands. In @quickdesign/cli, Spy Brands queries a competitor ad library and covers three kinds of results: ads for an individual brand, cross-brand winners and this-week trends.

The README's quickstart shows one command that searches for a brand by name and another that lists the ads of a given brand ID:

```bash
quickdesign spy brands --search "Kizik" --human
quickdesign spy brand-ads <brand-id> --status active --sort most_impressions --limit 5
```

The first prints its results in pretty-printed form because of `--human`. The second asks for active ads only, sorted by `most_impressions` and limited to 5.